Guests at a ski resort ask a concierge bot built on `claude-opus-5-6` which lifts are running. The bot has a lift-status function, yet the chat shows no answer and the function never fires.

The Claude Messages API is waiting on the application. A response whose `stop_reason` is `"tool_use"` means Claude is calling a tool; the app runs it and returns the result. The call arrives as a `tool_use` block with an `id`, a `name` and an `input`. The reply is a user message holding a `tool_result` block whose `tool_use_id` matches that `id`:

```python
{
    "role": "user",
    "content": [
        {"type": "tool_result", "tool_use_id": "toolu_123", "content": "Summit lift open"}
    ],
}
```

If the same response contains a server tool call that still lacks its result block, that call completes in a later response. With Resumable Messages (beta) enabled, follow its steps for `tool_use` instead.